With `agent_identity.wag` set on a rollback target that has workload authorization grants (beta), the operator of self-hosted Claude Managed Agents also replaces every missing or changed `wag` vault credential. The steps match those for giving an agent access: declare the MCP server on the agent, have the authorization server allow the agent, add the credential, and check the response. Hosts removed for the rollback return only afterward. The `ant` CLI adds a credential like this:

```bash
ant beta:vaults:credentials create \
  --vault-id vlt_011CZkZDLs7fYzm3hXhGLUvx \
  --display-name Tickets \
  --beta managed-agents-2026-04-01,self-hosted-2026-12-01 \
  --auth '{type: wag, mcp_server_url: "https://mcp.example.com/tickets", scope: "tickets:read"}'
```